The Yardi Virtuoso plugin for Claude is meant for three groups of professionals: those in investment, those in property management and those in asset management. With the plugin, they put queries in natural language to four kinds of material, namely financial models, predictive maintenance insights, market analysis and portfolio data.